**Turning a single agent tool on or off**

To make one tool available to Claude, or withhold it, without changing the rest of the toolset, a Terraform configuration for a Managed Agents agent overrides the toolset-wide `default_config` at the level of that tool. In the Anthropic provider's `anthropic_beta_agent` resource, the override is the optional Boolean `enabled`, written in the tool's entry (for example `glob`, `grep`, `read` or `web_fetch`) under `tools.agent_toolset_20260401.configs`.

```terraform
tools = [{
  agent_toolset_20260401 = {
    configs = [
      { read = { enabled = true } },
      { glob = { enabled = false } }
    ]
  }
}]
```